**Q: When does Managed Agents actually check an agent's geography pin? Only when I create the agent?**

Creation is one of three checkpoints. In Claude Managed Agents (beta header `managed-agents-2026-04-01`), the `inference_geo` pin in an agent's `model` config sets which geography serves its model requests. It is validated against the workspace's residency policy at these points:

1. When the agent is saved.
2. When a session is created from the agent.
3. On every turn that session serves.

Passing the first check does not settle the later ones. An agent that saved successfully can still fail at session creation or on a later turn if the workspace's `allowed_inference_geos` list no longer includes its geography.